Dispatchers at heating-repair firms link their Claude organizations to a job-notes app. When `auth.claude.com` is busy, the app sleeps a fixed half second and resends, whatever came back.

Claude Platform OAuth, a Beta Service, has a more specific rule for pushed authorization request (PAR) and token calls whose response lacks a string `error`. For requests other than a refresh:

1. On `501`, stop, because Anthropic has turned the endpoint off.
2. On `429` or any other `5xx`, retry with backoff. If a `retry-after` header is present, wait at least as long as it says.
3. On any other status, treat the request itself as faulty.

Send the retries from the app's own code, since an HTTP client's automatic retries might not run for such a response. A refresh follows its own failure procedure instead of this list.